**Can a batched Claude request be retried on another model after a refusal?**

Not through the server-side mechanism. Having the Claude API rescue a declined request on a second model inside the same call is the job of the beta `fallbacks` parameter, and batch requests cannot carry it: the Batches API rejects it. A shared helper that adds `fallbacks` to every `claude-fable-5-2` request therefore has to leave it off whenever the request is headed for a batch.